**Deciding which prompts need explicit structure**

Two traits identify the Claude prompts that gain the most from explicit structure. One is volume: the prompt carries a large amount of context or data. The other is variety: instructions, data, examples and further content types appear together in one complex prompt. The clearer the structure is made, the better Claude can understand the request and respond to the author's specific needs. For prompts with either trait, the technique to apply is wrapping each portion of content in descriptive XML tags like `<docs>` or `<my_code>`.